Chloe inherited a shell alias from a former teammate for launching Claude Code. When she uses the alias, the mod she installed never appears. When she types `claude` herself, it works. The debug log names her mod, followed by `not loaded:` and this reason:

```text
installed plugins that are not managed load no hooks module in this mode (--bare)
```

The refusal names its own cause: Claude Code was started with the `--bare` flag. In that mode, installed plugins that aren't managed don't load a hooks module, so Claude Code refuses the one belonging to her mod.

Chloe opens the alias definition and finds `--bare` among its arguments. The message points to how the session was started rather than to an error in the mod's code, so she starts Claude Code without `--bare` when she wants the mod to run.